Agents and sessions play separate roles in Claude Managed Agents (beta). The agent is a resource that bundles five things: the model, the system prompt, the tools, the MCP servers and the skills. You create it one time. Each session then starts by referencing the agent's ID, and the bundled settings shape how Claude behaves during that session. Agents are also versioned, which makes a single persona and set of capabilities easier to manage when many sessions rely on it.